**Reading a tau2-bench results file**

Anthropic's "Picking the Right Model" workshop, from the Code with Claude conference, includes a Claude Code skill called eval-audit-and-sweep. The skill audits an LLM evaluation and then runs it across models and inference settings. Its reference file for Sierra's tau2-bench explains how to pull numbers out of each run's `results.json`.

Every `results.json` holds a list named `simulations`, and four measurements come from each entry in it.

The outcome sits in `reward_info.reward`. A value of 1.0 means the agent passed.

Cost is found in `agent_cost`. This field is already a dollar figure computed ahead of time, so nobody needs to apply token prices again.

Output tokens require a small calculation. Each simulation has a `messages` list, and the total comes from adding up `messages[*].usage.completion_tokens` for the messages whose `role == "assistant"`.

Latency follows the same pattern. Summing `messages[*].generation_time_seconds` across the assistant messages gives the agent's generation time for the task, and that sum is the latency metric the skill uses. The top-level `duration` field looks like a shortcut, but the reference says not to use it. That value includes retry backoff and the turns taken by the user simulator, the separate model that plays the user, so it measures more than the agent's own generation.

Two of the four values, then, are read directly (`reward_info.reward` and `agent_cost`), while the other two are sums restricted to assistant messages.